Elena writes a newsletter on open standards and needs accurate dates for a timeline of Model Context Protocol (MCP) governance. Her notes mix up when the governance group's founding document was written and when it became official.

The Changelog in the MCP Governance Working Group charter separates these events. The initial charter was dated 2026-05-06. On 2026-10-08 it was aligned with the WG/IG model from 2026-09, where WG stands for Working Group and IG for Interest Group. Core Maintainers approved the charter on 2026-10-11, three days after that alignment. Elena should use 2026-05-06 for the first version and 2026-10-11 for approval. The approval date matters beyond her timeline, because the group's success-criteria horizons and the interim Lead's term of no more than one year are both counted from it.